**Data flow of the Box connector in Claude Desktop on third-party inference**

The Box connector links Claude Desktop, when deployed on third-party inference, to Box's remote MCP server. Each device communicates with Box directly, so neither Box data nor Box tokens pass through Anthropic's infrastructure. There is one more destination to account for: anything Claude reads from Box becomes part of the conversation, and the conversation is sent to the organization's inference provider.